A partner in a small roofing business sees an add-on for their job-tracking software in the Claude marketplace and assumes that appearing there means Anthropic has checked how it behaves.

The Trussi AI listing says otherwise. Trussi AI is a plugin that connects the Trussi roofing CRM to Claude, and its page carries this warning: "Only use plugins from developers you trust. Anthropic does not control which tools developers make available and cannot verify that they will work as intended or that they won't change." For the partner, the decision rests on whether the business trusts the developer. The tools shown on the listing, such as `trussi_create_quote` or `trussi_get_pipeline`, are ones the developer makes available, and Anthropic cannot confirm they will stay the same.